**Worked Example: Matching a Course Launch to Kajabi Connector Tools**

Suppose a pottery teacher who runs a creator business on Kajabi wants to launch a course on glazing. She uses the Kajabi connector from the Claude marketplace, which lets Claude manage such a business directly inside Kajabi; its listing reads "Build and grow your Kajabi business with Claude." The connector supplies tools, which are named actions Claude can call. Her plan lines up with the tool names as follows.

**The product.** The course corresponds to `create_course` and its offer to `create_offer`. Were she to add a glaze recipe download or coaching, the connector also has `create_download`, `create_coaching` and `create_coaching_session`.

**The site.** A page for the launch matches `create_landing_page`, and a sign-up form matches `create_form`. For navigation there are `create_navbar` and `create_navbar_link`. An article about glazing fits `create_blog_post`, with `create_blog` available for the blog itself. The remaining content tools are `create_post`, `create_announcement` and `add_media`.

**The email.** A launch-day message fits `create_broadcast`. A series of emails involves two names, `create_sequence` and `add_sequence_email`. If she also wants a newsletter, the relevant pair is `create_newsletter` and `create_newsletter_post`.

Her minimum plan of a course, an offer, a landing page and a broadcast therefore points to four tools: `create_course`, `create_offer`, `create_landing_page` and `create_broadcast`.